When an always-on agent needs clarification or approval before acting, it can ask without stalling its other work. The current run stops, its session transcript is saved partway through the call, and the user sees the request, perhaps on an interactive card made with MCP Apps. The worker, which starts runs from the inbox of pending events, is free to handle other events during the wait. The user's reply arrives as an inbox event and triggers a new run on the saved session. Anthropic's "Building always-on agents" calls these deferred tool calls, the same pattern a Claude Code hook supports.